LISI stands for Local Inverse Simpson's Index. The sysVI reference of the scvi-tools skill (bio-research plugin, `anthropics/knowledge-work-plugins`) uses two LISI scores to evaluate cross-system integration, and they are read in opposite directions. According to that reference, a higher batch LISI means better mixing of the systems, that is, of the technologies or studies being integrated. A lower cell type LISI means better preservation of cell types.